When sales reps draft outreach using AI, or a new hire is writing content during week one, a company's distinctive brand knowledge can drop out, because it sits in old decks, outdated Confluence pages and the heads of a few long-serving senior people. This is the problem that Tribe AI sets out in the README as the motivation for Brand Voice, its Claude Cowork plugin.